**How long does modernizing one module take?**

Fifteen to 30 minutes is the rough time to build a single module, and about 15 minutes covers an uplift pilot, the first small unit of a version upgrade. The analysis steps are mostly shorter: about 5 minutes for brief, 5 to 15 for extract-rules, 5 to 15 for map, 5 to 8 for assess, and 3 to 4 for preflight. These approximate figures assume a codebase of tens of thousands of lines. They come from the README of `code-modernization`, the Code Modernization plugin in the `claude-plugins-official` marketplace.